When the agent in the Autonomous Coding Agent Demo (the `autonomous-coding` quickstart in anthropics/claude-quickstarts) attempts a bash command missing from its allowlist, a security hook stops the command. The block comes from the demo's defense-in-depth design, and the README treats it as intended behavior. Should the project need that command, a developer can permit it by opening `security.py` and putting it in `ALLOWED_COMMANDS`. The README files this case under "Command blocked by security hook".